Who holds the storage bucket decides who handles review for a platform's Enterprise Frontier Safeguards (EFS) customer. A bucket kept by the platform puts the work on the platform's own team. A bucket kept by the customer puts it on the customer, and the platform has no ability to submit a response to those cases. The platform still serves as the customer's point of contact in either arrangement. The items under review are called Safety Cases.